**I'm new to this. I edited the bucket name in the command the Claude Console gave me for EFS storage, and now the test says Anthropic couldn't assume the verify role. What do I do?**

Report it to your Anthropic account team. In Enterprise Frontier Safeguards (EFS), which is in beta, the **Connect storage** dialog supplies a command that creates your Amazon S3 bucket and the IAM roles Anthropic uses, and it is meant to be run exactly as displayed. If **Test setup** fails with "Anthropic could not assume the verify role" and the value you changed was the bucket name, the account team is the route to a fix. A changed organization ID or `RoleDigest` has different recovery steps.